After a week of white pages with purple gradients, Rashid tells his team that Claude cannot design and that mockups need another tool. His API requests carry no design guidance at all.

The Claude Cookbook guide "Prompting for frontend aesthetics" (October 21, 2025), whose Python notebook calls `claude-sonnet-5-5`, reaches a different conclusion: Claude has strong design capabilities but defaults to safe, generic choices. Three prompting techniques reliably produce more distinctive output.

1. Target specific design dimensions: address typography, color, motion and backgrounds individually.
2. Reference concrete inspirations, such as IDE themes or cultural aesthetics, without being overly prescriptive.
3. Explicitly avoid common defaults by naming them, for example Inter, Roboto, Arial or purple gradients on white backgrounds.

The guide's full aesthetics prompt, a block in `<frontend_aesthetics>` tags, applies all three. Rashid can append it to his system prompt or CLAUDE.md file.